A senior litigator remembers a junior's timeline in which every single line was highlighted as critical. It was no help in deciding what to read first, and he wants to know whether an AI-built timeline will repeat the mistake.

The chronology skill in Anthropic's claude-for-legal litigation-legal plugin addresses this directly. It ranks events as 🔴 Key, 🟡 Relevant or ⚪ Background, and it attaches a rule of discipline to the top tier: "a chronology of 300 entries with 300 🔴 tags has no tags." If everything is marked as key, the mark no longer separates anything.

The skill gives Claude two instructions to prevent this. It should reserve 🔴 for events that would genuinely move a factfinder, the person or body deciding the facts. When it is in doubt, it should use 🟡. The litigator's review can then start from a 🔴 list held to that standard.